Customers who write to support in a less common language should have their tickets routed almost as accurately as everyone else's. For a router built on Claude, the way to verify this is to calculate routing accuracy language by language and look at how far the non-primary ones fall. A decline that stays within 5–10 percent meets the suggested benchmark for the success criterion named multilingual handling.